When an accident is reported to an insurer, the task is known as first notice of loss, and it is the kind of narrow job for which DXC Technology builds a dedicated agent. DXC designs each of these agents for one insurance job only, which lets clients start small, prove value and then scale, according to Anthropic's customer story on the company. The name DXC uses for these single-job agents is Smart Apps.